**I assumed the Sentry plugin for Claude Code works from some periodic snapshot and gives you bare error messages. Is that the case?**

No. According to its listing in the Claude plugin marketplace, the Sentry plugin for Claude Code provides real-time access to your error data. The listing also names three things that come with that data: severity indicators, user impact metrics and direct links to Sentry issues. A result in Claude Code therefore carries an indication of how serious an error is, a measure of its effect on users, and a link to the corresponding issue in Sentry.